In an open-source note-taking plugin, people pick which Claude model summarizes their notebooks. The maintainer keeps a hand-typed table of how much text each model accepts and how long its answer may be. The entry for Claude Opus 5.6 (`claude-opus-5-6`), for example, reads 1M tokens of context window and 128K tokens of max output, the synchronous Messages API limit. Every new model means another manual edit and another chance for a typo.

The Models API removes the need for copying by hand: it lets a developer query a Claude model's limits and capabilities from code. The plugin can ask the Claude API about a model when it needs the figures, so the maintainer no longer has to type them in. The request format is described in the Models API reference at https://platform.claude.com/docs/en/api/models/list.